While writing a weather-lookup tool for a sailing app, a Go developer assigns a plain string to the tool's `Description` and finds that the field expects a different type. He considers taking pointers to local variables as a workaround.

The Anthropic Go SDK has constructors for this. Most optional primitive request fields have the type `param.Opt[T]`, tagged `omitzero`, and they are set with functions such as `anthropic.String(string)` or `anthropic.Int(int64)`.

```go
tool := anthropic.ToolParam{
	Name:        "get_coordinates",
	Description: anthropic.String("Accepts a place as an address, then returns the latitude and longitude coordinates."),
}
```

A `param.Opt[T]` field that he never sets stays out of the request to the Claude API. If he wants an actual zero to be sent, he sets it explicitly, as in `anthropic.Int(0)`. This lets the SDK tell "not provided" apart from "provided as zero", since the zero value goes out only when he asked for it.